`anthropic-workspace-id` is a request header that carries a workspace ID to the Claude API. With the Anthropic Rust SDK (beta), it has to be set when the API key in use is a personal key or a service account key that is scoped to the organization. The header's value is the ID of the workspace being selected.